# Pull request feedback: a Python helper that force-stops a work item

The change under review adds a helper for administrators of a self-hosted Claude Managed Agents server, written with the Python SDK:

```python
client = Anthropic()

def contain(session_id, environment_id):
    client.beta.environments.work.stop(
        session_id,
        environment_id=environment_id,
        force=True,
    )
    print("contained")
```

**Comment 1: check the result.** A work item is a session's entry in its environment's queue. Force-stopping it ends the worker's token for that session, but the helper never confirms the outcome. Keep the return value and verify that the state is `stopped`:

```python
work = client.beta.environments.work.stop(
    session_id,
    environment_id=environment_id,
    force=True,
)
print(work.state)
```

**Comment 2: deleted sessions.** Passing a deleted session's ID returns a `404` error. Mention that in the docstring, along with the need for an administrator's credential.

**Comment 3: the name promises too much.** This call is the second of three steps that follow pausing the session's agent. The sandbox is stopped first (with your own workers, the container or VM running the session's tools; on Kubernetes, any `Terminating` pod of the session too). Credentials come third. Something like `force_stop_work_item` is more accurate than `contain`.

**Comment 4: point to the credential step.** Each credential the sandbox could read has to be revoked and replaced, for example the environment key of a worker that polls for work. Code holding the server API key can unpause agents.

**Comment 5: don't automate the restart.** The description suggests restarting servers afterward. That does address event streams opened by a leaked key or worker token, which can otherwise stay open. A restart also erases any server that has no database, so leave it as a deliberate choice. Streams opened by a single sign-on token end a minute after the token expires.